The `/draft-response` skill in Anthropic's customer-support plugin includes a fill-in template for acknowledging a bug report. It thanks the customer, names the impact, confirms escalation to engineering at a stated priority level, lists what is known and commits to a dated update. Its central lines are:

```
I've confirmed the issue and escalated it to our engineering team as a
[priority level]. Here's what we know so far:
- [What's happening]
- [What's causing it, if known]
- [Workaround, if available]

I'll update you by [specific date/time] with a resolution timeline.
```